**My CLI for Claude skills will have a `new` command and a `release` command. What should each one call?**

The Claude Platform Skills API has exactly two `POST` operations, and they map onto your commands:

| Command | Operation | Request |
|---|---|---|
| `new` | Create Skill | `POST /v1/skills` |
| `release` | Create Version | `POST /v1/skills/{id}/versions` |

Create Skill carries no ID in its path, so `new` has no skill ID to put in the URL. Create Version names an existing skill in its path, so `release` needs that skill's ID as an argument. Running `release skill_abc123` would send `POST /v1/skills/skill_abc123/versions`.